Default Attack Surface Reduction, stage 1 of the attack-surface-analysis skill in Anthropic's Claude Security plugin, is not a bug-hunting stage, but it says what to do if a likely vulnerability turns up mid-audit. Claude is told to flag it immediately and to treat the details as sensitive. All reporting of the vulnerability, coordinated disclosure included, is left to the user.